A ticket-resale dashboard reuses one helper for creating and editing the keys its Claude Managed Agents sessions use. The helper sends only the flag that someone changed, and the results look inconsistent.

The cause is how `injection_location` treats a partial object on `environment_variable` vault credentials. This setting picks the request parts, `header` and `body`, where the real secret is substituted.

On create, any field left out of the object defaults to `false`. This value produces a header-only credential:

```json
{ "header": true }
```

On update, fields merge one by one. This value disables body substitution and leaves `header` unchanged:

```json
{ "body": false }
```

Sending that second object on create would resolve both fields to `false`, which returns 400 because one location must remain enabled. The helper should send both flags when creating and may send a single flag when updating.